**PagerDuty Pre-Commit Risk Score on migrations and authentication code**

PagerDuty Pre-Commit Risk Score has a suggested use after edits to database migration files or authentication code. The developer runs the command:

```
/risk-score
```

The plugin then identifies structural risk signals in the diff and cross-references those signals with past incident patterns. This surfaces whether similar changes have preceded incidents in the last 90 days.